Claude Haiku 5.5 rejects three request features that code written for Claude Haiku 4.5 may use. Each of them returns a 400 error: `budget_tokens` (the manual extended thinking setting), assistant prefill, and non-default sampling parameters. The sampling rule is tighter on API version `2026-10-21`, where any value for a sampling parameter is rejected, including the default one.